**What goes inside one item of `tools`? Claude Messages API, raw JSON.**

Three fields: `name`, `description` and `input_schema`. The `name` identifies the tool, and the `description` says in words what it does. The `input_schema` lays out the arguments as an object with its own three keys. Its `type` is `"object"`, its `properties` lists each argument, and its `required` array names the arguments that must be present. Here is a complete definition with one mandatory string argument, `location`:

```json
{
  "name": "get_weather",
  "description": "Get current weather for a location",
  "input_schema": {
    "type": "object",
    "properties": {
      "location": {"type": "string", "description": "City name"}
    },
    "required": ["location"]
  }
}
```

The word `description` appears at two levels in this example. The outer one covers the whole tool, while the one under `location` tells Claude that the argument is a city name.